**I'm trying the Anthropic Terraform provider from my own terminal. How do I log in so that `terraform apply` has a credential?**

Log in with the `ant` CLI, then select the profile through an environment variable. The README of the Anthropic Terraform provider gives these two steps for terminal use:

```sh
ant auth login --profile admin --scope org:admin
export ANTHROPIC_PROFILE=admin
```

The login command names the profile `admin` and the scope `org:admin`, and the export sets `ANTHROPIC_PROFILE` to that same profile name. Unset `ANTHROPIC_API_KEY` and `ANTHROPIC_AUTH_TOKEN` as well, because the provider uses those variables ahead of a profile. After that, run `terraform init` and `terraform apply`.